**`managed-agents-2026-04-01` and GitHub repository work**

`managed-agents-2026-04-01` names the one beta header that GitHub access in Claude Managed Agents requires. Beta headers give access to experimental features and new model capabilities before they become part of the standard API. GitHub access, which covers cloning repositories, reading them and creating pull requests, carries beta status on every model, including `claude-opus-5-6` and `claude-haiku-5-5`.